**Comparison: the harness and the Canopy app**

Two technology stacks appear in anthropics/riv2025-long-horizon-coding-agent-demo, the archived re:Invent 2025 demo of an agent that builds web apps from GitHub issues. The harness is the system that runs the agent. Canopy is the app the agent builds, a serverless monorepo.

| Concern | Harness | Canopy |
|---|---|---|
| Where server-side code runs | AWS Bedrock AgentCore (Graviton, ARM64) | AWS Lambda (Node.js 20) with API Gateway HTTP API |
| Main libraries | Python 3.12, `claude-agent-sdk`, `bedrock-agentcore` | React 18/19, Vite 6/7, Tailwind CSS v4, React Router v7 |
| Where state or data is kept | AWS SSM Parameter Store for state coordination | Amazon DynamoDB, single-table design |
| Role of CDK | AWS CDK (TypeScript) and CloudFormation define infrastructure | esbuild bundles code through CDK `NodejsFunction` |

Several layers are listed only for the harness. Its model is `us.anthropic.claude-opus-4-6-v1`, reached through Amazon Bedrock. Observability comes from AWS Distro for OpenTelemetry (ADOT) and CloudWatch Logs. Amazon ECR is the container registry, and AWS Secrets Manager holds secrets. Five GitHub Actions workflows provide CI/CD, S3 and CloudFront host the frontend, and Playwright runs the harness's end-to-end tests.

Canopy has its own list. Zod schemas in the `shared/` package act as source of truth for shared types. The UI components come from shadcn/ui, Radix UI and lucide-react, while @dnd-kit handles drag and drop and Recharts draws charts.